On the Anthropic managed version of Claude Models on Google Cloud, your organization on the platform itself is where you create user profiles, the records that attribute requests to end customers. Authentication uses Google Cloud credentials, not an API key. There are two ways to make the calls: the latest version of the SDK client for Claude Models on Google Cloud (Anthropic managed), or the organization-level base URL. Profiles created in this organization need no link first.